Once installation of a Claude Enterprise MCP tunnel is finished, an Owner has one credential to revoke, and the running install has no need for it. That credential was good for only 1 or 7 days to begin with. It gave the tunnel stack's setup component the ability to add certificate authorities (CAs) to the tunnel, view them, and revoke them. It is called the setup token.